Haiku pricing on the Message Batches API, the asynchronous bulk option of the Claude API, differs between the two versions. Claude Haiku 4.5 has a single rate: $0.50 / MTok (per million tokens) for input and $2.50 / MTok for output. Claude Haiku 5.5 is priced by prompt length. Prompts up to 100,000 tokens cost $0.05 / MTok for input and $0.25 / MTok for output, while prompts over 100,000 tokens cost $0.25 / MTok for input and $1.25 / MTok for output.